**Advisor tool pairing on Claude Fable 5.2 and Claude Mythos 5.2**

The advisor tool, in beta on Claude Platform, pairs an executor (the model running the request) with an advisor model named in its own `model` field. An executor running Claude Fable 5.2 or Claude Mythos 5.2 accepts two advisors only: `claude-fable-5-2` and `claude-mythos-5-2`. Claude Fable 5 executors accepted other advisors, among them Claude Fable 5 and Claude Opus 5.5. Naming either of those with a Claude Fable 5.2 executor returns a 400 error, so change the advisor's `model` in the same edit that changes the executor's.